**Context tied to one project's folder**

Some background matters for a single project and should come into play when that project's local folder is selected. Claude Cowork handles this with folder instructions, kept in the Customize panel of Claude desktop. Their content can change without the user editing it: as Claude learns more about the way the user works, it can revise them itself in the course of a session.